**Q: Tier Design in the `k12-lesson-differentiation` ELA teacher plan: what format?**

One `table` block. The `k12-lesson-differentiation` skill in anthropics/k12-teacher-skills rules out three labeled paragraph stacks. The columns are Below (Group A), At (Group B) and Above (Group C), and there are four rows:

- **Grounded in:** the prerequisite standard for Below and the forward standard for Above, each by code plus gist, and "—" for At.
- **Scaffolds / extension:** fragments of at most 25 words per cell.
- **Conferring move:** one specific prompt per tier.
- **Worksheet tasks:** the tasks printed on that tier's student material.

A cell may hold "—" wherever a field doesn't apply to that tier.